"Claude Code Analytics API" and "Claude Enterprise Analytics API" name two separate APIs, even though the Admin API reference documents them side by side. The deciding factor between them is the Claude product an organization manages. Organizations that use the Claude Platform call the Claude Code Analytics API, and Claude Enterprise organizations call the Claude Enterprise Analytics API. An organization that has both products can provision a key for each API and query each one for its own data.